**What decides whether a new session connects at startup**

Whether a fresh local or SSH session in the Claude Desktop Code tab joins Remote Control by itself, and so appears on your other devices, normally depends on the Remote Control dropdown in **Settings > Code** or **Settings > Claude Code**. Before any choice has been saved there, Desktop falls back to a key in user or managed settings. A `false` value in managed settings stops automatic connection regardless of the dropdown. That key is `remoteControlAtStartup`:

```json
{
  "remoteControlAtStartup": false
}
```